**What's the generic event for "someone edited this workspace"?**

That is `platform_workspace_updated`, whose object in the response schema is named `PlatformWorkspaceUpdated`. The Claude Compliance API includes it in the results of `GET /v1/compliance/activities` to record that a workspace was updated. Its `workspace_id` is the tagged ID of the updated workspace, and an optional `updates` array lists the fields that changed, such as `name` or `display_color`, with previous and current values. Some workspace events have their own types, including `platform_workspace_member_updated` for member changes and `platform_workspace_rate_limit_updated` for rate limits, so include those in `activity_types[]` when you want them as well.